**"Your account is on hold" versus `Login expired` in Claude Code**

"Your account is on hold" is the error Claude Code shows when it tries to renew a saved claude.ai login and the renewal fails because the account itself is suspended. It takes the place of `Login expired · Please run /login`, the message normally displayed after the OAuth service rejects the stored refresh token. Seeing the on-hold error during a renewal therefore points to the account's suspension as the cause.